A law school IT manager gets a message from the clinic: what should be checked before students put real case material into an AI session?

The README of Claude for Law School Clinics, a plugin in Anthropic's anthropics/claude-for-legal repository, lists two items that bear on her answer. The first is the clinic's Claude account tier and its data retention and training policies. The README says Team, Enterprise, Work, Education and individual accounts have different guarantees about retention, training use and subprocessor handling, so she must confirm what applies to the clinic's own account.

The second is the handling of privileged and confidential material. With the supervising attorney, she needs to settle what gets pasted into sessions, where outputs are stored, who has access, how long material is retained and how student turnover affects access.